**I assumed I could send back my own result for the agent's toolset calls in any Managed Agents environment. Is that right?**

It isn't. The event that does this in Claude Managed Agents (beta) is the user tool result event, `BetaManagedAgentsUserToolResultEvent`. The client sends it to provide the result of an agent-toolset tool execution, and it is valid only on `self_hosted` environments.

The reason for the restriction is where the tool runs. In a `self_hosted` environment, sandbox-routed tools are executed by the client rather than the server, so the client is the party that has a result to report. Don't confuse it with `user.custom_tool_result`, a separate event with which the client provides the result of a custom tool execution.